"We expect churn between 4-6% based on historical patterns" is an example of an estimate expressed as a range instead of a single figure. Wording of this kind avoids false precision, where one exact-looking number conveys unwarranted certainty. The preference for ranges is an instruction to Claude in the statistical-analysis skill, which ships in the data plugin of Anthropic's anthropics/knowledge-work-plugins repository.